When a task calls for more or less thinking from Claude Opus 5.6 than the default gives, the request can pick another level. The default is `medium`. Below it is `low`, and above it are `high`, `xhigh` and `max`. These values are effort levels, and the Messages API takes them in `output_config` under the key `effort`. Here a Python request asks for `high`:

```python
client.messages.create(
    model="claude-opus-5-6",
    max_tokens=16000,
    output_config={"effort": "high"},
    messages=[{"role": "user", "content": "..."}],
)
```